**`changes.json` as a plan file in an Agent Skill**

`changes.json` is the intermediate file in a worked example of plan-validate-execute, the Agent Skills pattern in which a script checks Claude's structured plan before it is carried out. The example task is updating 50 form fields in a PDF from a spreadsheet. Claude writes its plan to `changes.json`, and the file is validated before any change is applied. Skipping validation leaves four risks open: Claude might reference fields that don't exist, create conflicting values, miss required fields, or apply updates incorrectly.